**Support chat: "I don't see Opt in" on the Bedrock Zero Data Retention for Platforms card**

*An engineer asks a colleague about enrolling an AWS account so that their company can offer zero data retention (ZDR) to eligible end customers on Amazon Bedrock.*

**Noor:** Our admin accepted the terms five minutes ago. **Trusted access programs** has no **Opt in** button.

**Felix:** Are you signed in to the same AWS account? The card shows the button after Anthropic approves the account, which can take a few minutes. Tell the Anthropic account team if it goes beyond an hour. You can look up the status:

```bash
aws bedrock get-trusted-access-program \
  --program-identifier anthropic-zdr-platform \
  --region us-east-1
```

**Noor:** It now says `eligible`.

**Felix:** That's the status you need before opting in. If the page still lacks the button, opt in with the AWS CLI. The same advice applies when the page is missing the program or **Request access**.

**Noor:** So a missing card doesn't mean we're excluded?

**Felix:** Right. The sign that AWS doesn't offer the program to an account is `ResourceNotFoundException` from `aws bedrock start-trusted-access-program-account-application`. In that case you send the AWS account ID to the account team.

**Noor:** The button just appeared. Do I click?

**Felix:** Only if all ineligible traffic has left the account. Then click **Opt in**, and click **Opt in** a second time to confirm. Does this account serve Claude Fable?

**Noor:** It does.

**Felix:** Then wait for the account team's answer before opting in. They should have heard at the start which accounts you plan to use and which serve Claude Fable, and been asked whether you can offer ZDR and whether terms accepted earlier cover it.